"If I point this at a model that can't return typed data, will I quietly get plain text back?" asks the developer of an aquarium care app. She requests feeding schedules as Swift structs and sometimes tries model IDs that she declares by hand.

No silent downgrade happens. She uses Claude for Foundation Models, the beta Swift package that exposes Claude through Apple's Foundation Models framework on the OS 27 betas. There, `generating:` asks for a value of a `@Generable` type. When the chosen `ClaudeModel` lacks structured output among its capabilities (its declared list of what it accepts), the package throws `LanguageModelError.unsupportedGenerationGuide`.

Every compiled-in constant, such as `.sonnet5` for Claude Sonnet 5 or `.opus5_5` for Claude Opus 5.5, includes the capability. Her hand-declared models are where to look if the error appears, and a `catch let error as LanguageModelError` clause receives it.